**Q: I already inline MCP resources in Claude API messages. For a JSON resource I'd rather upload it as a file and get an ID back. Is there a Python helper?**

Yes: `mcp_resource_to_file`, in `anthropic.lib.tools.mcp`. It converts a Model Context Protocol (MCP) resource into a file object that the Anthropic Python SDK can upload. Read the resource through your own initialized MCP session, then pass the converted object as the `file` argument of `client.files.upload`:

```python
from anthropic.lib.tools.mcp import mcp_resource_to_file

file_resource = await mcp_client.read_resource(
    uri="file:///path/to/data.json",
)
uploaded = await client.files.upload(
    file=mcp_resource_to_file(file_resource),
)
print(uploaded.id)
```

Here `client` is an `AsyncAnthropic()` instance and `mcp_client` is the MCP session. The uploaded file's ID is in `uploaded.id`. You need the `mcp` extra (`pip install "anthropic[mcp]"`, Python 3.10 or later).